A release engineer trimmed her build pipeline to keep installs lean. Now the team's TypeScript code-review agent works on every developer's laptop yet has no Claude Code program on the build machine, even though that platform is supported. The pipeline's install step reads:

```bash
npm ci --omit=optional
```

That flag explains the gap. The TypeScript Claude Agent SDK, `@anthropic-ai/claude-agent-sdk`, bundles a native Claude Code binary and delivers it through npm optional dependencies. Any install that skips optional dependencies gets no binary, whether or not the platform is supported.

She has two ways to repair it. The first is to reinstall without skipping optional dependencies, which here means removing `--omit=optional` from the command. The second is to keep the lean install, install Claude Code natively on the build machine, and set `pathToClaudeCodeExecutable` to the path of that installation.